A bike-share operator's maintenance agent stopped carrying repair notes between shifts shortly after someone added a tidy-up script that deletes hidden files from working folders on the depot's server.

The script removed a file that Claude Managed Agents depends on. In a self-hosted environment, every memory store directory under `/mnt/memory/` contains a marker file named `.anthropic-memory-store`. `EnvironmentWorker`, the Python, TypeScript or Go SDK worker that downloads stores and syncs them with Anthropic, won't sync a directory whose marker is missing or altered. The agent may keep writing files locally, but that directory is no longer reconciled with the store.

The remedy is to leave the marker alone. Exclude `/mnt/memory/` from the tidy-up script, and make sure no formatter, search-and-replace pass or other housekeeping job deletes or rewrites `.anthropic-memory-store`.